**Programmatic tool calling with input examples: the Go `Tools` slice**

Programmatic tool calling and input examples can share one tool definition in the Anthropic Go SDK. The `Tools` slice below declares the code execution tool first, then a custom `lookup_order` tool with a name, a description, a schema that requires `order_id`, the `AllowedCallers` list and one example input. All of these types are non-beta.

```go
Tools: []anthropic.ToolUnionParam{
    {OfCodeExecutionTool20260120: &anthropic.CodeExecutionTool20260120Param{}},
    {OfTool: &anthropic.ToolParam{
        Name:           "lookup_order",
        Description:    anthropic.String("Look up an order by id. Returns it as JSON."),
        InputSchema:    anthropic.ToolInputSchemaParam{Properties: map[string]any{"order_id": map[string]any{"type": "string"}}, Required: []string{"order_id"}},
        AllowedCallers: []string{"code_execution_20260120"},
        InputExamples:  []map[string]any{{"order_id": "A-1001"}},
    }},
},
```